In Anthropic's small-business plugin, month-end-prep is the first link of the /close-month command. The skill reconciles the accounting ledger against payment processor settlements and produces the close packet. A request to close the month or close the books routes to /close-month, and that command runs month-end-prep first, before it refreshes the forecast and distributes the packet.